`refresh_token` is an extra field in the Step 3 token response of Sign in with Claude (beta), the response to exchanging the code and code verifier. It is added when the app has **Offline access** turned on and requested the `offline_access` scope. Hold on to it, and in Step 5, when creating or linking the account, save it with the user's `sub`, overwriting any earlier refresh token.